`multiagent` is a top-level field on an agent in Claude Managed Agents (beta, header `managed-agents-2026-04-01`). It configures the agent as a coordinator and carries its roster, the list of other agents it may delegate to within one session. The roster is not a parameter of `sessions.create()`, and it is not an entry in the agent's `tools[]` array. Changing the roster takes two steps: update the coordinator agent's `multiagent` field, then start a session that references that agent.